To check a paid Reddit ad against official policy, the Reddit Ads Optimizer – Automations.app plugin for Claude provides a dedicated skill. The review covers the ad copy, the claims, the audience context and the disclosures, according to the plugin's listing in the Claude marketplace. This policy check is performed by the skill called reddit-ads-ads-policy, which like the plugin's other skills is read-only.